The `_meta` field is where a request declares its protocol version in Model Context Protocol (MCP) revision `2026-07-28`. Every request carries this declaration, not only the first one a client sends. The `MCP-Protocol-Version` header is the HTTP counterpart: when the transport is HTTP, the version travels in that header in addition to appearing in `_meta`.